**Q: A teammate republished an artifact I'm also working on, and Claude in my local Claude Code session didn't react. It used to start responding by itself. Will I overwrite their version?**

The quiet behavior came with Claude Code 2.1.274 (September 17, 2026), which changed artifact watching in local sessions. A new version of an artifact published elsewhere no longer starts a turn. Claude learns about it from a later result of the Artifact tool.

On overwriting, the same release improved artifact publishing: a publish built on an older version began to be stopped before it is sent, and the newer page is provided to merge. So if Claude's edit is based on the version before your teammate's, that publish is halted and the newer page is there to merge with.